**Where does the find-jobs skill in Recruiter BFF look for openings, and does it dump everything on me?**

The find-jobs skill in the Recruiter BFF plugin for Claude scans three things, according to the plugin's listing: your saved searches, company job site searches, and your watchlist. It doesn't hand over the raw results. It filters them against what you want and then shows you the matches. The scan is on demand, meaning it runs when you ask for it; scheduled scans are set up by a different Recruiter BFF skill, job-search-automation.